**Two API calls or one?** *Our EFS workspace sends both safety data and transcripts to our bucket, and I want to disconnect it through the Admin API.*

One call can do it. In Enterprise Frontier Safeguards (EFS, in beta), a workspace's `inference_data_privacy` has two storage fields that can name your customer-owned bucket: `safeguards_storage` and `transcripts_storage`. Set whichever of them names the bucket to type `internal`, or both together. In Python:

```python
import anthropic

client = anthropic.Anthropic()

workspace = client.beta.organization.workspaces.update(
    "wrkspc_01AbCdEfGhJkLmNpQrStUvWx",
    inference_data_privacy={
        "safeguards_storage": {"type": "internal"},
        "transcripts_storage": {"type": "internal"},
        "human_review": {"type": "enabled"},
    },
    betas=["efs-2026-10-01"],
)
```

`human_review` is there because Anthropic can refuse a detach that leaves Anthropic Human Review off. Setting `safeguards_storage` to `internal` also takes the workspace off EFS, so close its open Safety Cases beforehand.